Tickers alone say nothing about how much of a portfolio the stocks make up or when they were bought. A family office manager reviewing Microsoft and Apple positions with Claude supplies those details herself, in the same prompt that asks for market data. In the example portfolio performance review workflow, the FactSet retrieval prompt lists the metrics wanted for MSFT and AAPL and then closes with a sentence about the portfolio:

```
These holdings represent 60% of my portfolio with initial investments made in Q1 2024.
```

She swaps in her own share of the portfolio and her own purchase date. The retrieval needs the FactSet integration enabled in Claude, and using a provider's data may require a separate subscription or API key from that provider.